Querying portfolio data, analyzing investments, searching for entities and retrieving performance metrics from within Claude are four tasks that one connector in the Claude marketplace says it supports. A fifth listed capability is access to Chronograph's help documentation. All five belong to the Chronograph MCP server, which connects Claude to a user's Chronograph data.